**Q: Python dev, first time with Claude refusals. What are the class names for automatic fallback, and do I need a try/except around the call?**

A: The Python SDK's client-side refusal fallback (beta) uses two names: `BetaRefusalFallbackMiddleware` for the middleware, and `BetaFallbackState` for the state object. Python passes the state with a `with` block rather than a request option:

```python
state = BetaFallbackState()

with state:
    ...  # your beta-namespace Create a Message call
```

Keep your exception handling. On a non-streaming request, when a retry on a fallback model returns an error, the Python SDK raises that error. It doesn't move on to the next entry in the list the way the C# and Ruby SDKs do, so a failure from a fallback model reaches your code as an exception.